Even with administrator rights, a DevOps lead at a cheese subscription service is denied when she tries to purge an old version of a file from the Amazon S3 bucket connected to Claude. She suspects a broken permission.

The denial is deliberate. The file is under `slab/` in customer-owned storage for Enterprise Frontier Safeguards (EFS, in beta). The bucket policy contains a statement named `NobodyHardDeletesSlabVersions`, which denies `s3:DeleteObjectVersion` under that prefix to every person and every role. Anthropic's own roles are denied too.

The lifecycle rules are the only thing that can permanently delete a `slab/` object version, and they do so at least 3 days after the delete that made it old. This protection has two conditions: versioning must be on, and the statement must remain in the bucket policy.